While borrowing ideas from the example dev container in the `anthropics/claude-code` repository, network engineer Farah pauses at two extra capabilities being granted to the container. Her company already filters outbound traffic with its own equipment, and she wants to know whether Claude Code breaks if she drops them.

It does not. The reference container includes a script, `init-firewall.sh`, that limits outbound traffic to the destinations the script allows. Running a firewall inside a container requires extra permissions, which is why the reference adds the `NET_ADMIN` and `NET_RAW` capabilities through `runArgs`. Neither the script nor the capabilities are required for Claude Code itself.

Farah can leave all of them out and rely on her own network controls. A team that does want the in-container firewall keeps the script together with both capabilities.